"Version and lock the set" is one of the eval rules in the agent playbook from Anthropic's forward deployed engineering (FDE) team. Teams hillclimb, meaning they iteratively refine the agent's instructions to raise its benchmark performance, against a frozen version of the eval set, and new cases go into the next version. Sometimes a case proves wrong and must be removed or corrected, especially when the set is small. The team should account for that before comparing two runs, so a score change reflects agent performance and not the eval set.